Reviewing a pull request for a plant-care reminder app, Priya notices that the step fetching GitHub's signed token never says who the token is meant for, while the settings on Anthropic's side expect a specific recipient.

That recipient is the audience. In Workload Identity Federation (WIF), which trades a GitHub Actions identity token for a short-lived Anthropic access token for the Claude API, the audience is chosen at the moment the token is requested. In a shell step it is a query parameter:

```
"$ACTIONS_ID_TOKEN_REQUEST_URL&audience=https://api.anthropic.com"
```

In JavaScript with `actions/github-script`, it is the argument:

```js
const token = await core.getIDToken('https://api.anthropic.com');
```

The decoded token then carries `"aud": "https://api.anthropic.com"`. The federation rule, which determines the runs that can authenticate, matches that claim inside its `match` object with `"audience": "https://api.anthropic.com"`. Priya asks the author to add the audience to the request.